**Don't assume the old link survived a failed scope change**

Billing to a customer can stop even though the exchange meant to change their scopes reported an error. The earlier connection might have ended before the failure, and until another code exchange succeeds, requests billed to that customer are refused. An example is adding `offline_access` to a `billing:attribution` connection. In the Linked billing beta on Claude Platform, which bills Claude API usage to a customer's Claude organization, this warning applies when the scope-change exchange fails with a 5xx response.